**Does a prompt cache miss say anything about container state?**

When a Claude API request misses the prompt cache, for instance because `tool_choice` changed and invalidated the messages cache, a developer may wonder whether the container where Claude runs code is tied to that event. It is not. For the code execution tool, container state and the prompt cache do not depend on each other. A cache hit or a cache invalidation describes reuse of the prompt prefix and is no indicator of what the code execution container holds.